**Q: Document blocks in a deployment's initial user message can come from four kinds of source, if I remember the Terraform schema properly. Is that the right count?**

Yes, four. In the Anthropic Terraform provider's `anthropic_beta_deployments` data source, `items.initial_events.user_message.content.document.source` is the source of the document data, and its nested variants are `base64`, `file`, `text` and `url`.

The `base64` variant carries encoded document data, `file` refers to a previously uploaded file, `text` carries plain text, and `url` gives an address to fetch the document from. Image blocks in the same user message differ on one point: their `source` has only `base64`, `file` and `url`, with no `text` variant. All of these attributes are read-only.